The maintainer of a brewery's inventory tooling traces his script's outgoing traffic and notices something uneven. Some calls carry a beta header that he never wrote, while others have none.

This is expected when setting up customer-owned storage for Enterprise Frontier Safeguards (EFS), a beta feature that keeps a workspace's Sealed Safety Data in your own bucket. The Admin API calls fall into two groups:

* **External Storage requests.** An External Storage is Anthropic's record of your bucket, not the bucket itself. The `ant` CLI and the Anthropic SDKs put `anthropic-beta: efs-2026-10-01` on these requests without being asked.
* **Workspace requests that set `inference_data_privacy`.** Neither the CLI nor the SDKs add the header here.

For the second group he supplies `efs-2026-10-01` himself: through `--beta` in the CLI, or by passing the value to the SDK.